A technical writer named Tomás uses a server called `docs` in Claude Code. One of the instruction packs it offers, `pdf`, formats reports in a way he dislikes, and he keeps launching it from habit. He wants that one gone, and some days he would like all of them gone.

These packs are MCP skills, delivered by an MCP (Model Context Protocol) server, and Claude Code `deny` permission rules block them. Tomás runs `/permissions` in the terminal and chooses a scope. To block only the `pdf` skill, he adds this to `deny`:

```text
Skill(docs:pdf)
```

To block every skill from the server, including skill commands he types himself, he adds this instead (Claude Code v2.1.331 or later):

```text
Skill(mcp__docs__*)
```

Neither rule stops normal resource reads from `docs`, so Claude can still read the server's resources.